A request from Claude can go out without its credential in some Claude Tag channels if an allow entry matches that request too. Avoid this by not creating allow entries for requests that a credential already handles. A request can also match more than one credential. Between credentials at an equal level, the pick is outside your control; otherwise Claude Tag sends whichever ranks first in its order of precedence. Both cases concern Bundle credentials in the Claude Tag API, a beta for Claude Enterprise organizations only.